**Comparison: Audit, Guide Builder and Consistency Review in Brand Tone Skills - Automations.app**

Three skills in the Brand Tone Skills - Automations.app plugin for Claude all concern a brand's voice, yet each takes different inputs and does a different job. The table sets them side by side.

| Skill | What it works from | What it does |
|---|---|---|
| `brand-voice-audit` | Approved brand writing samples | Identifies recurring voice traits, language patterns and inconsistencies |
| `brand-voice-guide-builder` | Approved examples, audience needs, positioning and editorial rules | Creates a practical brand voice and tone style guide |
| `brand-voice-consistency-review` | A batch of copy, plus supplied approved voice rules, terminology and claims evidence | Identifies brand drift and prioritizes concrete revisions |

The audit and the consistency review both examine writing, which makes them easy to confuse. In the audit, the approved samples are the object of study, and voice discovery is one of the purposes. It marks off what was observed in the samples from what is only a guess. The consistency review is given approved rules and measures a batch of copy against them, keeping a transparent audit rubric as part of the work.

The guide builder differs from both because its product is a style guide rather than an assessment. It fits the case in which a team, or an AI assistant, needs an on-brand writing standard that can be reused.